**Scribe 5-Minute Preflight Runbook**

The Scribe 5-Minute Preflight Runbook is a checklist that lives in the `scribe` skill of the partner-built Zoom plugin for Claude, published in the GitHub repository anthropics/knowledge-work-plugins. Its instruction is to use it before deep debugging of a Zoom Scribe transcription integration. The checklist walks through confirming the right product, the credentials, the mode selection, the storage and webhook inputs, and the post-processing contract. It then lists quick probes to run and a fast decision tree that maps common symptoms to their likely causes.